The browser callback in an OAuth PKCE flow is not a Model Context Protocol (MCP) request and never carried `Mcp-Session-Id`, so servers already pass a correlation value through the OAuth `state` parameter. Changing that value from the session ID to a nonce generated by the server completes the PKCE fix. Maps that pin a session to a user can be dropped when each request is authenticated independently. Both edits touch authentication code and deserve a review, as SEP-2567 (created 2026-03-11) advises for this mostly mechanical migration.